**The names `SseException`, `AnthropicServiceException`, `AnthropicIoException` and `AnthropicException` blur together for me. How far does each one reach in the Java SDK for the Claude API?**

Think of three widening circles with one class off to the side. `SseException` is the narrowest and covers only error events that arrive inside a stream. `AnthropicServiceException` covers those events plus every error response, whatever its status. `AnthropicIoException` stands apart, handling connection failures, client timeouts and connections that drop in mid-stream. `AnthropicException` covers all of the above.

Since a class also catches its subclasses, order the blocks from narrow to broad:

```java
} catch (SseException e) {
} catch (AnthropicServiceException e) {
} catch (AnthropicIoException e) {
} catch (AnthropicException e) {
}
```

All four classes are in `com.anthropic.errors`.